**Lookup table: retired names found in older Claude API code**

A developer who inherits an integration often meets identifiers that newer Claude API versions don't return. The table dates several of them. Versions are the date strings sent in the `anthropic-version` header.

| Name in old code | Where it appeared | Removed in | Use now |
|---|---|---|---|
| `exception` | Responses | `2023-06-01` | Legacy value, removed |
| `truncated` | Responses | `2023-06-01` | Legacy value, removed |
| `data: [DONE]` | Streaming events | `2023-06-01` | Removed as unnecessary |
| `roles` | Admin API RBAC groups | `2026-10-21` | `role_ids` |
| `group_id` | Admin API RBAC group members | `2026-10-21` | `rbac_group_id` |
| `name` | Admin API RBAC roles | `2026-10-21` | `display_name` |
| `actor.email` | Claude Enterprise Analytics API per-user reports | `2026-10-21` | `actor.email_address` |
| `summaries` | Claude Enterprise Analytics API activity summaries response | `2026-10-21` | `data` |

**Reading the first three rows.** A check for `data: [DONE]` points to a client written for the streaming format of `2023-01-01`. Version `2023-06-01` changed more than that marker: it made every server-sent event (SSE) a named event instead of a data-only event, so the parser around the check needs attention too. Branches that test for `exception` or `truncated` date from the same period.

**Reading the RBAC rows.** RBAC refers to role-based access control. The `group_id` change also covered the response to removing a group member, not only member listings. A text search for `name` will match widely; only its use on RBAC roles is covered by that row.

**Reading the analytics rows.** Both the per-user usage report and the per-user cost report lost `actor.email`, so each consumer needs the new field.